Every environment's sandbox pods have to be ended before an older self-hosted Claude Managed Agents release replaces the new one on Kubernetes. The component that manages them is scaled to zero first, with a wait whose timeout is 2 minutes for its running pods to be deleted. Substitute each environment's namespace for `cma` after `-n`:

```bash
kubectl -n cma scale deployment cma-dispatcher --replicas=0
kubectl -n cma wait --for=delete pod -l anthropic.com/role=dispatcher \
  --field-selector=status.phase=Running --timeout=2m
kubectl -n cma delete pod -l anthropic.com/role=sandbox
```

That component is the dispatcher, and its Deployment is `cma-dispatcher`.